**What goes in my EKS Pod spec to get a token that the Claude API accepts?**

*Looking for the YAML for Workload Identity Federation with a projected service-account token.*

Set `serviceAccountName`, add a `projected` volume with a `serviceAccountToken` source, and mount it read-only. These are the token-related parts of the spec:

```yaml
spec:
  serviceAccountName: inference-worker
  volumes:
    - name: anthropic-token
      projected:
        sources:
          - serviceAccountToken:
              audience: https://api.anthropic.com
              expirationSeconds: 600
              path: token
  containers:
    - name: app
      image: your-registry/inference-worker:latest
      env:
        - name: ANTHROPIC_IDENTITY_TOKEN_FILE
          value: /var/run/secrets/anthropic.com/token
      volumeMounts:
        - name: anthropic-token
          mountPath: /var/run/secrets/anthropic.com
          readOnly: true
```

The mount path `/var/run/secrets/anthropic.com` plus `path: token` gives `/var/run/secrets/anthropic.com/token`, the value of `ANTHROPIC_IDENTITY_TOKEN_FILE`. The Anthropic SDK reads its identity token from that file. The container also sets `ANTHROPIC_FEDERATION_RULE_ID`, `ANTHROPIC_ORGANIZATION_ID`, `ANTHROPIC_SERVICE_ACCOUNT_ID` and, when the rule covers multiple workspaces, `ANTHROPIC_WORKSPACE_ID`.